Grace builds software for a small law office and has just added a document-reading tool named `read_doc_contents` to her Python Model Context Protocol (MCP) server. She wants proof that it returns the right text for one known file.

The MCP Inspector, the browser-based tester in the Python MCP SDK, checks a single tool in four steps once she has started it with `mcp dev mcp_server.py` and connected to her server:

1. Select `read_doc_contents` from the list in the Tools tab.
2. Enter a document ID, such as "deposition.md", in the `doc_id` field.
3. Click "Execute Tool". That is the version 2 label; version 1 says "Run Tool".
4. Check that the result reports success and contains the expected output.

The `mcp dev` command now opens version 2, so Grace needs Node.js 22.19 or later.